Only staged JavaScript, TypeScript and Python files get linted by the validation hook in the example `code-quality` plugin for Claude Code. The selection comes from one pipeline, whose result is stored in `CHANGED_FILES`:

```bash
git diff --name-only --cached | grep -E '\.(js|ts|py)$' || true
```

If no staged file matches those extensions, the hook prints `{"systemMessage": "No code files changed. Validation passed."}` and exits 0 without running a linter. The script that applies this filter is `validate-commit.sh`, shown in the standard plugin example of the plugin-structure skill in the anthropics/claude-plugins-official repository.